**Four questions behind Wordsmith's choice of Claude**

Wordsmith, which builds AI legal technology for in-house legal teams, made Claude the core of its drafting engine. Anthropic's case study of the company gives reasons that can be read as four questions.

**1. How does the model score on legal work?** Wordsmith ran a comprehensive evaluation across 40 use case categories with a model-agnostic framework, one not tied to any single model. Claude scored approximately 30% better than alternatives in Wordsmith's legal evaluation suite, where the company typically saw single-digit improvements. The framework "lit up green" across the board. The case study does not name the Claude model version that was tested.

**2. Does the output read like a lawyer's work?** Legal documents need precise formatting, specific language and contextual understanding. According to the case study, existing solutions turned out "homogenized" documents that looked AI-generated. CEO Ross McNairn said a really average homogenized NDA (non-disclosure agreement) is "not that helpful," while output that structurally understands the blueprint of a good legal document reaches "a whole different league of usefulness."

**3. Can the data be controlled?** Integration with AWS Bedrock gave Wordsmith ephemeral data handling, jurisdiction locking and scalability across regions. Data stays ephemeral and jurisdiction-locked for EU and US requirements.

**4. Will cautious buyers accept it?** McNairn said Claude's trustworthy brand made it "a much easier sell" to risk-conscious legal departments. In his account, lawyers trust Claude "because of how seriously they take the ethical components."